For an internal tool at an online bookshop, a developer is designing a form in which colleagues pick a codebase for an agent to study. She needs to know which inputs to mark mandatory and which can stay blank.

The form maps onto the `github_repository` session resource in Claude Managed Agents, a beta feature under the header `managed-agents-2026-04-01`. Two fields are required. `type` must be the string `"github_repository"`, so her tool can fill it in, and `url` identifies the repository. The smallest valid entry in Python looks like this:

```python
resources = [
    {
        "type": "github_repository",
        "url": "https://github.com/org/repo",
    },
]
```

Three fields are optional: `authorization_token`, `mount_path` and `checkout`. Leaving out the last two gives `/workspace/<repo-name>` and the default branch. A blank token has consequences, though: private repositories fail to clone, and `git push` fails on public ones.